**The payloads of `session.updated` and `session.usage`**

The payload of `session.updated` in Claude Managed Agents is partial. It contains only the fields that a session update changed, and the event fires when at least one field did change. Removing a session's budget, for instance, shows up as `budget: null`. `session.usage` works differently: it is a snapshot of the session's cumulative usage and tracked list cost, so its figures describe the session so far rather than a change since the previous event.